**Telling users why the speed option is unavailable**

Support tickets keep reaching Olga, who owns a desktop writing assistant: customers ask why fast mode is off. Her team began rebuilding the eligibility logic themselves, checking account type, provider and environment one by one.

That duplicate logic is unnecessary with the TypeScript Agent SDK. `SDKResultMessage`, the final result message, has a `fast_mode_disabled_reason` field whose code names the check that blocked fast mode. The app can map each code to a sentence in its own interface instead of re-deriving availability. The field requires Claude Code v2.1.219 or later.

```typescript
// inside the loop over query() messages
if (message.type === "result" && message.fast_mode_disabled_reason) {
  console.log("Fast mode blocked:", message.fast_mode_disabled_reason);
}
```

When nothing blocks fast mode, the field is absent. Olga shouldn't present that absence as proof of a fast response, because a request may still run at standard speed.